Finance at a coworking-space booking company wants two answers before approving daily reviews of agent behavior: which model does the work, and who pays for it. The developer runs the agents on a self-hosted Claude Managed Agents server and is proposing risk detection.

The reviews are calls to Claude Haiku 5.5. Those calls go through the company's inference provider, and the checks are billed to the organization. Running the server in-house does not make them free.

For context on the work involved, a check sends each new or changed session, together with the agent's setup, to Claude and receives findings back. Checks run daily, and someone can also start one with **Run check** in the console on the server. The risk detection pricing details are where finance should look for the cost.